An internal operations script uses the Claude client's low-level HTTP methods to send a payload that it has already encoded as bytes. The call worked on the `anthropic` Python SDK 0.x and breaks after the upgrade to 1.x.

The cause is the argument that carries the data. In 1.x, `body=` on `client.get`, `client.post`, `client.put`, `client.patch` and `client.delete` is always JSON-serialised. Raw `bytes` go through `content=`, and so do iterators used for streaming uploads. The path below is a placeholder:

```python
# Before (0.x)
client.post("/v1/example", body=b"raw payload", cast_to=httpx.Response)

# After (1.x)
client.post("/v1/example", content=b"raw payload", cast_to=httpx2.Response)
```

Two things change on that line. The argument name moves from `body` to `content`, and `cast_to` now names `httpx2.Response`, because the 1.x HTTP layer moved from `httpx` to its maintained fork `httpx2`. Data meant to be sent as JSON stays in `body=`.